After a product launch wraps up, Sofia, a workplace-tools administrator, wants her Go housekeeping program to remove the launch channel's entry from the list of Slack channels in her company's Claude organization.

The matching call in the Anthropic Go SDK is `Delete` on the beta `ClaudeTag.SlackChannels` service. It needs a context, the entry's `id` as a string and a params struct:

```go
deleted, err := client.Beta.Organization.ClaudeTag.SlackChannels.Delete(
	ctx, id,
	anthropic.BetaOrganizationClaudeTagSlackChannelDeleteParams{},
)
```

This sends DELETE /v1/organizations/claude_tag/slack_channels/{id}. The value that comes back is `*anthropic.BetaClaudeTagDeletedSlackChannel`, not the `*anthropic.BetaClaudeTagSlackChannel` that `New`, `Get` and `Update` return. In that type name, "Deleted" comes after "ClaudeTag", which is worth checking if Sofia declares the variable's type by hand.